**Briefing: which tool runs a lead-finder search**

Anthropic's Small Business plugin, published in the anthropics/knowledge-work-plugins repository, includes a skill called lead-finder that sources look-alike companies for a business owner. What the owner has connected determines how the search runs.

**Apollo connected.** This is the primary path.

**Clay connected.** Clay stands as a peer of Apollo, and whichever one is connected runs the search. Claude uses `find-and-enrich-company` to get the look-alike companies and `find-and-enrich-contacts-at-company` to get the people. Both are metered, and the skill requires Claude to name the estimated credits before it searches.

**No data provider connected.** Claude turns to web research. Like the Apollo path, this route is meant to end in a real list, and the skill supports it with a table showing where each industry's companies are listed. Three of its entries illustrate how much the starting point changes with the target:

- An owner selling to manufacturers gets a search through supplier directories, trade show exhibitor lists and industry registries.
- An owner serving nonprofits gets a search through grantmaker databases, state charity registries and foundation 990 filings.
- An owner targeting property management companies gets a search through property records, apartment association rosters and listing sites.